A team running a warehouse scheduling assistant keeps a switch that sends live conversations back to Claude Opus 5.5 if its rollout of Claude Opus 5.6 goes badly. The developer assumes that the older model will pick up the newer model's reasoning about shift conflicts.

It won't. Reasoning from Claude Opus 5.6 doesn't carry over to any other model. That holds in a rollback like this one, and it holds in a refusal fallback, where a declined request is retried on another model. The API drops the thinking blocks (the parts of the history that hold reasoning) that the other model can't read, and it doesn't bill for them.

The assistant should still send the full history on every Messages API request. If the team flips the switch again and the conversation returns to Claude Opus 5.6, that model reads its own thinking blocks again.